An account director writes quarterly business reviews in a particular way and wants Claude to learn it, but he has never written code. He needs a custom Skill, a folder of instructions, scripts, and resources that teaches Claude a workflow. The easiest way to create one is through conversation with Claude, with no code or manual file creation:

1. Start a new chat and describe it: "I want to create a skill for writing quarterly business reviews."
2. Answer Claude's interview questions, such as what the skill should do and what makes good output.
3. Upload any reference materials, such as templates, style guides, brand assets, or examples.
4. Use Save skill on the file Claude generates to add it to the Skills list.

Claude then invokes the Skill automatically on relevant tasks. Skills require Code execution and file creation to be enabled.